`null` in the expiry field of a Claude Files API response means that the file has no expiry. This holds for TypeScript calls through `client.files` without a beta header (SDK 0.119.0 or later). If the field is missing altogether, see whether the request still sends `files-api-2025-04-14`, since that header causes the field to be returned only for files that have an expiry. The field in question is `expires_at`.

```typescript
import Anthropic, { toFile } from "@anthropic-ai/sdk";
import fs from "fs";

const client = new Anthropic();

const uploaded = await client.files.upload({
  file: await toFile(fs.createReadStream("report.pdf"), undefined, {
    type: "application/pdf",
  }),
});
console.log(uploaded.expires_at); // null
```